Turning study material into flashcards without leaving Claude is the job of a marketplace plugin called Quizlet. Three kinds of input are named in its Claude marketplace listing: a prompt, a file, or a set of notes. According to that listing, a person requests a flashcard set on whatever topic they choose, and Quizlet takes care of everything after that. The plugin's tagline is "Flashcards, instantly".